**My script compares `status` to the string "completed" on Claude Academy enrollments and never matches, even for people who finished. It's just a string, right?**

No, it's an object. In the response from `GET /v1/organizations/academy/enrollments`, `status` carries its value under a `type` key:

```json
"status": {
  "type": "enrolled"
}
```

Compare `status.type` instead. The defined values are `enrolled`, `in_progress` (a lesson was started), `completed` and `withdrawn`. A completed status also includes `completed_at`, which is null when the date isn't known. If you meet a `type` you don't recognize, count it as not completed.

Calls need an Admin API key with the `read:academy` scope in a Claude Enterprise organization. Claude Platform (Claude Console) organizations and organizations with HIPAA readiness enabled aren't eligible.